**`LITELLM_MASTER_KEY` in gateway configurations for Claude's Office add-ins**

`LITELLM_MASTER_KEY` is the environment variable from which a LiteLLM gateway reads its master key in the example `config.yaml` files for Claude's Office add-ins. The examples for Amazon Bedrock, Google Cloud Vertex AI and Microsoft Foundry all end with the same two blocks:

```yaml
litellm_settings:
  drop_params: true

general_settings:
  master_key: os.environ/LITELLM_MASTER_KEY
```

Set the variable before you start the proxy. A LiteLLM proxy with no master key accepts every request without authentication. LiteLLM is a third-party proxy that Anthropic does not endorse, maintain or audit.